A developer on a warehouse inventory assistant is writing response logs and wants three separate entries: the Claude API left a property out, sent it as null, or sent a value. A single Java null check blurs the first two.

The Anthropic Java SDK tells them apart on `JsonField`, the raw-value wrapper returned by underscore-prefixed methods such as `_id()`. `isMissing()` means the property is absent from the JSON response, while `isNull()` means it was set to literal null. For values that are present, `asString()` returns an `Optional<String>` and checks whether the value was provided as a string; `asNumber()` and `asBoolean()` do the same for their types.

```java
import java.util.Optional;
import com.anthropic.core.JsonField;

JsonField<String> id = client.messages().create(params)._id();

if (id.isMissing()) {
    // Absent from the JSON response
} else if (id.isNull()) {
    // Set to literal null
} else {
    Optional<String> jsonString = id.asString();
}
```